A media company keeps a small exceptions tracker listing the Claude Enterprise security controls whose risk it has chosen to accept. One morning a control that had shown `failed_check_accepted_risk` no longer does. The setting behaves as before, and only the text in `current_value` reads differently.

The tracker pulls from the Compliance API Security posture endpoint, `GET /v1/compliance/organizations/{organization_id}/security_posture`, where each control entry has a `current_value` and a `status`. In Security posture results, if Anthropic rewords a control's current value, an accepted risk on that value is not in effect. This matters for counts, because controls with an accepted risk in effect are rated `passed`.

The developer saves each control's `current_value` from every response. When an accepted-risk status disappears, the tracker compares the old and new text and flags the control for its owner to review.